**Q: Is there actual code I can read for the OAuth metadata lookup that Claude.ai's MCP deprecation notice describes? And where do I ask if I get stuck?**

A: The draft announcement on removing the path-aware discovery fallback, in Anthropic's anthropics/claude-ai-mcp repository, points to the Model Context Protocol (MCP) Python SDK. It says the current authorization server metadata discovery logic can be found there, linking to the file `src/mcp/client/auth/utils.py` in modelcontextprotocol/python-sdk, lines 122 to 162 at commit `1a943ad085dac042ccb705ab0ca307cb5de7229b`.

Questions about the change, which has an effective date of January 8, 2026, and requests for help migrating an MCP server go elsewhere. The draft asks for those to be opened as issues in anthropics/claude-ai-mcp.